One question about the weather can take two Claude API requests when Claude thinks and calls a tool:

```text
User:      What's the weather in Paris?
Assistant: [thinking] [tool_use: get_weather]
User:      [tool_result: 20°C, sunny]
Assistant: [thinking] [text: It's 20°C and sunny in Paris.]
```

Both assistant lines belong to the same assistant turn, yet each comes from its own request and is limited separately. The setting behind that separate limit is `max_tokens`, which covers an individual request and doesn't bound the multi-request turn. Giving Claude something to aim for across the full loop is the job of a task budget.